**`guardrail: {id, version}` on Claude apps gateway Bedrock upstreams**

`guardrail` is a setting on Claude apps gateway Bedrock upstreams that Claude Code 2.1.281 introduced. It has two fields:

```
guardrail: {id, version}
```

The setting applies an Amazon Bedrock guardrail to every request sent through those upstreams. One condition governs its use: set it on all of the gateway's Bedrock upstreams, or on none of them.